**Q: Our farm already runs on AGRI. Is there a way to have Claude work in it for us, rather than me copying things back and forth?**

Yes. The Claude marketplace lists a connector named agri-mcp.tcit.cl for this purpose. It lets Claude work directly inside your environment in AGRI, the cloud farm-management platform used by agricultural operations across Latin America. The listing sums up its scope in one line: "Manage farm operations in AGRI: labor tasks, harvest, irrigation, inventory, purchasing and cost reports." Those six areas cover field work, stock, buying and reporting. You need an AGRI account to use the connector, and its actions run with the permissions of the connected user.